**Strict mode as a gate on server tools**

Strict mode (`strict: true`) decides whether a server tool executes in the Claude API: a strict server tool runs only on a call that matches. Code execution is the exception to that rule. There is a further effect in requests that Inference hooks govern. After a mismatched strict call there, the response can stop with `schema_enforcement_failed` instead of running server tools or MCP tools. A response with that stop reason should be discarded.